For an afternoon, the founder of a knitting-pattern marketplace hunts through settings for a switch that would send her Claude charges to the company's Google Cloud bill. Her pattern-description feature has been calling the Claude API directly, and she hopes to keep the same Anthropic organization.

The offering she wants is Claude Models on Google Cloud (Anthropic managed), which bills through Google Cloud Marketplace. The switch doesn't exist, though. An existing Anthropic organization can't be converted into one for this offering, and that holds for an organization used directly with the Claude API.

The move is a cutover to a new organization, and creating it comes first. Account setup includes subscribing to the Marketplace listing, enabling `claude.googleapis.com` and `anthropic-managed-claude.cloudpartnerservices.goog` on the project, and clicking **Activate** on the Claude page in the Google Cloud console to set up the Anthropic organization.